**MCP tunnels: Claude API only**

An MCP tunnel lets a Claude Managed Agents (beta) agent reach a private MCP server. Tunnels are in research preview and need an access request. They are offered solely on the Claude API, so Claude Platform on AWS and Claude Models on Google Cloud (Anthropic managed) don't have them. The limit holds for both environment options, the cloud environment and the self-hosted sandbox.